**The description field in skill frontmatter**

The `description` field is a required part of a Claude skill's YAML frontmatter, the header of SKILL.md. Anthropic's "The Complete Guide to Building Skills for Claude" says it must include both what the skill does and when to use it (trigger conditions). It has to be under 1024 characters and contain no XML tags (`<` or `>`). It should also include specific tasks users might say and mention file types if relevant. The recommended structure is:

```
[What it does] + [When to use it] + [Key capabilities]
```